The `description` of a Claude Messages API tool can tell Claude how to prepare inputs before a call. A Claude Academy example, the `lookup_project_status` tool of the fictional consultancy Meridian, gives two such instructions: expand a partial job number to the full format, and use the `fields` parameter to narrow the result. The relevant excerpt reads:

```text
if only a partial number is given (e.g. 'the 0142 job'), normalize it
to the full MEG-YYYY-NNNN format before calling. Pass the fields
parameter to fetch just the fields the question needs instead of the
whole record.
```